**If I ask Claude to run cost basis in TRES Finance, it just fires off a new calculation without looking at what's already running, correct?**

That's mistaken. The tres-cost-basis skill in the TRES Finance plugin for Claude Code includes a guardrail called "Status check before trigger". It tells Claude to check the current cost basis calculation status before triggering a recalculation. If the status is already `IN_PROGRESS`, Claude is to let the user know that the calculation is still running. Two other checks also come first: the organization must have a cost basis strategy defined, such as FIFO or LIFO, and Claude is told to confirm with the user, since triggering a calculation counts as a mutation.